**Read and Write Apple Notes: What the Extension Does and How It Gets Access**

Read and Write Apple Notes is an extension in the Claude marketplace on claude.com. Its tagline reads "Read, write, and manage notes in Apple Notes," and its purpose is to let Claude interact with the Notes app on macOS. Four kinds of action are described: creating notes, reading them, updating them and listing them.

The extension exposes these abilities as tools, meaning named operations that Claude can use. There are four, and their names line up with the four described actions:

| Action | Tool |
|---|---|
| Listing notes | `list_notes` |
| Reading a note | `get_note_content` |
| Creating a note | `add_note` |
| Updating a note | `update_note_content` |

According to the marketplace listing, the extension works through macOS automation features, and the user has to give explicit permission through macOS security prompts. The wording of that statement contains a mismatch. It says the extension uses automation "to interact with the Messages app" and needs permission "before accessing Messages or Contacts." Messages and Contacts are therefore the things that the listing names as protected by the prompts, while the title, the tagline, the description and all four tool names refer to notes. An accurate summary of the extension keeps both points: it is described as working with the macOS Notes app, and its permission sentence names Messages and Contacts.